`onlyInOtherProjects` and `notInSettings` are boolean fields on objects in the `available` array that Claude Code prints for `claude plugin list --json --available`. `onlyInOtherProjects` is present and `true` when the plugin is installed only for other projects. `notInSettings` is present whenever the first field is. It is `true` when no settings that apply in the current project turn the plugin on or off, and `false` otherwise. Both require Claude Code v2.1.349 or later.

```bash
claude plugin list --json --available
```